Between sign-off and release, a construction-estimating tool's instruction folder passes through a build server, a shared bucket and two people's machines. The release engineer wants proof that the files going out are the files that were examined, and a way to know who authored each change.

The folder is an Agent Skill, a directory with `SKILL.md` and any bundled files that Claude uses. Claude Platform's enterprise guidance recommends two integrity measures for Agent Skills. The organization computes checksums of Skills once they have been reviewed and verifies those checksums at deployment time. It also uses signed commits in the Skill repository to ensure provenance.

In practice, the engineer records a checksum when the review of the estimating Skill finishes, and the release job recomputes it before uploading. A mismatch shows that the contents changed after review. Signed commits establish where the changes came from.